The exit conditions of Anthropic's example Python async tool loop for the Claude Messages API depend on how Claude's response stops and whether a call is still marked `running`. If Claude ends its turn with a call running, the loop waits up to 30 minutes for one to finish and then sends the late results, or ends if none finishes in time. If Claude ends its turn with nothing running, the loop ends. A different stop reason, such as `max_tokens`, also ends the loop, and that response is left out of `messages`.